A quality engineer at a machine shop has a batch of rejected brackets and a plant manager who wants one sentence explaining why they failed. She asks Claude, through the Claude for Manufacturing plugin in Anthropic's claude-plugins-official GitHub repository, to work out the cause.

The plugin's root-cause-capa skill (CAPA means corrective and preventive action) tells Claude not to hand back that single sentence. Its output is always a set of ranked candidate causes, and each one comes with the evidence that supports it and the evidence that contradicts it. The skill's reference on candidates and the 8D puts the rule as "ranked candidates with supporting and contradicting evidence", never one unqualified answer. What she can take to the manager is an ordered list showing which explanation leads and what still counts against it.